From Model Context Protocol (MCP) version 2026-07-28 onward, the list of skills that a server returns also includes the list-caching attributes of the base protocol (SEP-2549). That list is the result of `skills/list`. As for prerequisites, serving Agent Skills over MCP needs only the base Resources primitive and depends on nothing else. Both points belong to the Skills Extension as accepted in SEP-2640, a proposal created on 2026-04-23 whose later protocol changes are tracked in the current MCP specification.